An on-call runbook needs one entry that reliably answers "how do we make the agent quit?" For Claude Managed Agents (beta) on Claude Models on Google Cloud (Anthropic managed), "revoke Google Cloud access" is the wrong entry, because the session would go on working and its scheduled deployment would stay active. The runbook should name the Managed Agents stop controls. For the session, that is a `user.interrupt` event sent by itself. For the deployment, it is a pause, or an archive when the schedule should end for good. Neither deployment action stops sessions that are already running.